Nothing in the repository changed except the model ID, but the bedtime-story app now reads in jerky fragments. An old line in its system prompt says, "Never write a sentence longer than eight words."

Some Claude Fable 5.2 behaviors appear without any code change, which is why prompts carried over from earlier models need checking. This case is one of them. Claude Fable 5.2 follows style rules closely, and a hard limit on sentence length can make its prose choppy.

The developer should go through the prompt and ask of each style rule whether he wants it applied strictly. Where a numeric cap was only a stand-in for a goal, he can describe the goal instead, for example: "Write in simple, flowing language that is pleasant to read aloud to a young child." He then compares sample stories on Claude Fable 5.2.